A searchable catalog is on the wish list at a regional airline: one card per shared Claude setup in Slack, with a title, a summary, the written guidance, and what the setup gives Claude access to.

Each such setup is a Claude Tag Bundle. The Claude Tag API represents it as a `beta_claude_tag_bundle` object on `beta/organization/claude_tag/bundles`. That object holds the Bundle's name, description, and instructions, which fill the first three parts of the card. It doesn't hold the access that the Bundle grants, so the fourth part needs other requests. Get Bundle Repositories, for example, returns the Bundle's repository lists.

Two conditions come first. The API is available to Claude Enterprise organizations only, and it's a beta with the beta header `experimental-claude-tag-2026-10-21`.